**Q: Anything special about the results I send back for `computer_toolset_20260801` calls?**

Yes, two rules apply. First, echo the toolset name. In Claude's computer use toolset, actions such as `screenshot` and `left_click` are member tools, and their `tool_use` blocks arrive tagged with `toolset_name`. Every `tool_result` that answers one must include the same field:

```json
"toolset_name": "computer"
```

Second, the content of those results is limited to `text` and `image`; nothing else is allowed. If you're upgrading from `computer_20251124` or `computer_20250124`, update the code that builds results so it adds the field for each member call it answers.